Someone doing quantitative finance work in Claude may need stock market data of many kinds at once: stocks and options, fundamentals and earnings, SEC filings, indices, news, exchange rates, commodities and further trading signals. The Claude marketplace on claude.com carries an entry that offers all of these, the Alpha Vantage MCP Server, and it can be added to Claude from there.